A colleague told Tomasz to look under Data and Privacy to download his organization's activity record, but he can't find that page anywhere. His engineering firm runs Claude Desktop on a third-party provider (3P) and manages it from the Enterprise Admin Console.

The page is missing by design: an organization with that setup doesn't have Data and Privacy. Its audit logs, which are available for Enterprise organizations only, are exported from another place:

1. Open Organization settings.
2. Go to the Telemetry & updates page under Desktop 3P.
3. Click the "Export logs" button under Compliance.

Tomasz should know that this file leaves out some administrator changes, such as new API keys and saves of the Claude Desktop configuration and permission policies. The Compliance API's Activity Feed records those, starting when the Primary Owner turns on the Compliance API switch.